Priya directs social content for a fragrance label. Her draft for the middle clip of a three-clip ad piles up several loose gestures, and she is unsure how much direction one clip should carry.

According to the QuickDesign skill's narrative-arc reference, found in the anthropics/claude-plugins-community repository, each segment's prompt gets ONE prescriptive action line. That line names the segment's beat, meaning its step in the planned open, reveal, close storyline, and it has to be concrete enough that the Seedance video model can render it. Timestamps help, as in this fragment:

```
around the third second she lowers her hand…
```

The reference explains that Seedance follows the prescribed action, so the content of the action line is what ends up in the visual, unless the reference image contradicts it. Priya keeps the single movement that advances her story and states when it happens.